Who executes a custom tool in Claude Managed Agents once its call has been permitted? The client does. Consider a custom tool that looks up an order in the developer's own system: the agent requests it, the request evaluates to `ask`, and the client consents. The lookup has not happened at that point, since consent only clears the call to go ahead. The application must still run it. The request appears as `agent.custom_tool_use`, and the consent is a `user.tool_confirmation` with `result: 'allow'`.